**A bakery's ordering agent wants a fresh supplier password**

A bakery chain's agent runs on Claude Managed Agents (beta, header `managed-agents-2026-04-01`) and orders flour with a secret stored as a vault credential. The supplier issues a new secret, so the developer drafts a script for the `limited` cloud sandbox: archive the old credential, then create its replacement.

That script can leave the agent with no credential at all. Once a vault credential is archived or deleted, it can't be used again, and archiving or deleting a whole vault does the same to each credential inside it. The removal goes through with a key from the session's organization, but creating the replacement from the sandbox can fail with any key.

Both calls, the removal and the creation, belong on the developer's own machine, in CI, or on the bakery's servers.